**Q: How do I set how much drafting the legal-clinic skills do for my students, and can it vary by document type?**

Use the Pedagogy posture section of the guide that `/legal-clinic:build-guide` writes, in the legal-clinic plugin from Anthropic's claude-for-legal repository. The default takes one of three values: `assist` (the skill produces work product), `guide` (the skill produces structure and students fill in substance) or `teach` (students draft and the skill gives Socratic feedback). Three per-document overrides are optional:

```
pedagogy_posture_default: [assist | guide | teach]
pedagogy_posture_client_letter: [assist | guide | teach]
pedagogy_posture_memo: [assist | guide | teach]
pedagogy_posture_draft: [assist | guide | teach]
```

Below the settings goes a rationale of one or two sentences from you, which helps next semester's supervising attorney understand why you chose that posture.